Marek returns to Claude Code in December 2026 after a long break. His model is still Claude Opus 4.8, the `↯` icon sits next to the prompt, and the API rejects every request he sends.

The cause is fast mode, the higher-priced, high-speed configuration that the icon indicates. Fast mode for Opus 4.8 was deprecated on October 30, 2026, and removed on November 30, 2026. With Opus 4.8 as the model and fast mode on, the API rejects requests.

He has two ways out. To keep fast mode, he switches to Opus 5.5, which requires Claude Code v2.1.280 or later:

```
/model claude-opus-5-5
```

To stay on Opus 4.8 and accept standard speed, he turns fast mode off in the session:

```
/fast off
```